**Worked example: following one Anthropic Interviewer session from December 2025**

Priya uses Claude Pro and has Memory enabled. In December 2025 she completed a session with Anthropic Interviewer, the research survey tool from Anthropic. The stages below trace how her data is handled under the terms for sessions completed in that month.

**During the interview.** Because Priya had turned on Memory, Claude was permitted to access information from her previous conversations while interviewing her. That access is tied to the condition that Memory is enabled.

**In her later chats.** Priya's interview responses stay out of her Memory. Anthropic also does not use them to personalize her future conversations with Claude.

**In storage.** The contents of the interview are kept in Anthropic's secured back-end. The storage period is up to 5 years.

**Under review.** Suppose that Anthropic's product and research teams review Priya's responses directly. During that review the responses are de-identified from her user ID, such as her email address.

**When findings are published.** Anthropic may send Priya one follow-up email to share the published findings from the research interview. The email is a possibility and not a guarantee. The count is per interview: Anthropic may send one follow-up email for each research interview that a person takes part in.

De-identification and the follow-up email concern different activities. The first describes how responses are handled while product and research teams review them, and the second describes a message that Anthropic may send to share findings.